Buyers at an antiques auction house upload photos of lots along with long provenance notes, and Claude Haiku 4.5 drafts the catalog entries. For a large estate sale, the developer wants to know what goes in, what comes out, and how much fits.

Claude Haiku 4.5 accepts text and images and returns text, so the photos and notes can both be sent. Its context window is 200K tokens. Its max output is 64K tokens, which is the limit on the synchronous Messages API.

If the estate sale exceeds those sizes, every model in the current lineup has more room. Claude Fable 5.2, Claude Opus 5.6, Claude Sonnet 5.6 and Claude Haiku 5.5 each provide a 1M-token context window and 128K max output: five times the context and twice the output of Claude Haiku 4.5.